A bakery owner has approved the wording for a holiday ad and now needs the picture. She has no design tool hooked up, though her niece does graphic design on the side, and she wonders whether the job stops here.

It does not, under the ad-manager skill in Anthropic's Small Business plugin. The skill gives Claude two paths depending on whether Canva is connected. When Canva is connected, Claude generates the ad asset. When Canva is not connected, the creative brief, a written specification of the visual, becomes the deliverable. Claude hands it to the owner or the owner's designer, and the skill treats that as complete work rather than a half-finished task. The baker can pass the brief to her niece, who builds the image from it.